**Q: Our contractor template says the contractor "agrees to assign" all IP to us. That's the same as assigning it, right?**

Not according to the `ip-clause-review` skill in Anthropic's claude-for-legal `ip-legal` plugin. The skill treats a bare "agrees to assign" as a promise to assign rather than an assignment, and it warns that such wording can require a second document to perfect the transfer. What it has Claude look for is present-tense language: "hereby assigns" or "hereby irrevocably assigns and agrees to assign". The second version still contains "agrees to assign", but pairs it with a present-tense grant. If your template has only the promise, the skill tells Claude to flag the weakness at the top of its memo and propose replacement wording. The plugin's outputs are drafts for attorney review, not legal conclusions.